**Finding the Android WebView bridge examples for Zoom's virtual agent**

An Android developer connecting Zoom virtual-agent web content to native code faces three jobs: injecting a native bridge so that JavaScript can call Android methods, passing support handoff events along to the app, and setting a policy for how URLs open. The Zoom plugin for Claude, kept under `partner-built/zoom-plugin` in Anthropic's knowledge-work-plugins GitHub repository, treats all three in one place. Its headings for them are "Inject Native Bridge", "Handoff Relay" and "URL Governance". They appear among the Android examples of the plugin's virtual-agent skill, in the file named `js-bridge-patterns.md`.